An App Store app with Apple Health integration, grown from a simpler first app, was built by a non-engineer using Claude Design, Claude Code, and a browser sidebar that covered the web server, database server, and Apple developer tasks. The builder holds that "to lead in today's world, you have to become a builder yourself" and that "Transformation only happens if the CEO leads from the front." He is Wain Kellum, the CEO of Canto, speaking in Anthropic's "Voice of the CEO" customer story.